**Is there a way to keep Claude's processing in the US for our whole company?**

Yes. Claude Enterprise has an organization setting called US-only inference, offered on usage-based Enterprise plans. Inference is the model processing that takes place when Claude generates a response. With the setting turned on, every bit of your organization's inference runs on servers located in the United States.

Keep the scope in mind: the setting governs inference and nothing else. It doesn't determine where your organization's data is stored, and it doesn't change where connected third-party services, such as Slack or Google Drive, process data. It also costs more, because usage on Claude Opus 4.6, Claude Sonnet 4.6, and later models is billed at 1.1x standard API rates.